On Friday afternoon Sasha, Primary Owner of a game studio's Claude Team plan, asked for a copy of the studio's data. The email arrived, she flagged it for later, and on Monday morning the link led nowhere.

Download links for Claude organization data exports, which Primary Owners of Team and Enterprise plans can request, last 24 hours from the moment they're created. A link may also work only once, so the file should be downloaded right away. The fix for an expired link, or one that won't open, is to repeat the export. On the Claude web app or Claude Desktop, Sasha clicks her initials in the lower left corner, selects "Organization settings," opens "Data and privacy," and clicks "Export Data." A new link comes by email, and she downloads it while signed in.